**Rollup rule activation in TRES Finance**

Activation and deactivation of TRES Finance rollup rules, the rules that consolidate repetitive sub-transactions into one entry per interval, are managed by the backend processing pipeline. Neither action is directly controllable through the API. A newly created rule starts as PENDING and activates on the next processing cycle. The tres-rollup-rules skill for Claude Code lists this among its limitations when working through the TRES Finance MCP connector.